**Routing calls in a loop you own**

An architecture office logs every step its agent takes, so it drives the conversation with custom code instead of the SDK's tool runner. The agent reads zoning data on the web and enters it in a desktop drafting tool. The developer needs to know which object should answer each call.

With the browser and computer toolsets, in beta in Anthropic's Python and TypeScript SDKs, every call carries a `toolset_name` of `browser` or `computer`. Each toolset instance has a name as well: `toolset_name` in Python, `toolsetName` in TypeScript. Find the instance whose name equals the call's `toolset_name`, and answer the call with that instance's `tool_result` (TypeScript: `toolResult`).

The loop must also track failed calls separately for each toolset in every turn, and answer a skipped call with that toolset's own text.